Surfers along the California coast use an app whose agent searches for beach closures and board rentals, and the results keep drifting to other continents. The setting that fits in Claude Managed Agents is `user_location`, placed on the `web_search` entry in the `configs` array of `agent_toolset_20260401`.

```json
{
  "type": "web_search",
  "name": "web_search",
  "enabled": true,
  "user_location": { "type": "approximate", "country": "US", "timezone": "America/Los_Angeles" }
}
```

The object has `"type": "approximate"` and at least one of four optional fields: `city`, `region`, `country` and `timezone`. `country` is a 2-letter uppercase ISO 3166-1 code, and `timezone` is an IANA name like the one shown. An invalid IANA timezone, or a country the search provider does not support, is rejected with a 400 when the configuration is submitted. `user_location` exists for `web_search` only, not for `web_fetch`.